**Last step before we ship Claude Fable 5.2 to production: is one eval pass at a single setting enough, or should I test more than that?**

Test more than one setting. When you move from Claude Fable 5.1 to Claude Fable 5.2, the final review item is rerunning your evals, and the rerun should contain an effort sweep, meaning the same eval set run at several values of the effort parameter. Effort is how you control thinking depth, since adaptive thinking is always on for Claude Fable 5.2. Make `high` the first level in the sweep, because `high` is the default for Claude Fable 5.2. Then run the other levels and compare their results with that first run.